A greenhouse-control assistant needs 140 commands, covering vents, irrigation zones, grow lights and nutrient dosing. The developer wants every command defined as a strict tool, so that calls are checked against its schema. On Claude Sonnet 5.5 she had to sort the commands into bundles of 20 and run an extra step to guess which bundle a grower's message needed.

Claude Sonnet 5.6 removes the need for that step. Its schema complexity limits are higher: one request can carry 256 strict tools, against 20 on Claude Sonnet 5.5, so all 140 commands fit together.

Two checks come with the move. With strict tool use, Claude Sonnet 5.6 returns a 400 error for most keywords outside JSON Schema, such as `nullable`. A rare schema mismatch can also end with the stop reason `schema_enforcement_failed` (Amazon Bedrock returns an error instead), so check before running a call.